Two product leads at a board-game marketplace disagree about how their rules assistant should reach the internet. One wants it to look up publishers' latest rulebooks with little setup. The other wants every lookup and every link to pass through systems the company runs itself.

On self-hosted Claude Managed Agents, the deciding question is control. The built-in `web_search` and `web_fetch` tools suit agents that research a topic or read current documentation. They run through the inference provider, so queries and URLs can carry session text to the provider's search service and to the sites an agent reads. If search queries and URLs must stay under the operator's control, the right design is to give agents web access through the company's own MCP server instead. The first lead's goal points to the built-in tools, which are off by default; the second lead's goal points to the MCP server.